**Comparing the identifiers under `sources.reply_mode`**

The `anthropic_beta_claude_tag_slack_channel` resource in the public-beta Anthropic Terraform provider describes a Slack channel set up for Claude Tag. Its read-only `sources.reply_mode` block reports identifiers in two styles: strings prefixed with `slch_` or `slws_`, and Slack's own identifiers, which start with a capital letter.

| Path under `sources.reply_mode` | What it identifies | Starts with |
|---|---|---|
| `slack_channel.slack_channel_id` | The channel | `slch_` |
| `slack_parent_channel.slack_channel_id` | The parent channel | `slch_` |
| `slack_workspace.slack_workspace_id` | The workspace | `slws_` |
| `slack_grid_channel.slack.channel_id` | The channel, in Slack's identifier | `C` or `G` |
| `slack_grid_channel.slack.workspace_id` | The workspace the channel is in, in Slack's identifier | `T` |

All five fields are read-only strings. The first three sit directly inside their attribute, while the last two are nested in a further read-only attribute called `slack`, which holds Slack's own identifiers for the channel "under that other workspace." A Slack channel identifier looks like `C0456EFGH`, and a Slack workspace identifier looks like `T0123ABCD`.

Field names differ between the two styles as well. A workspace appears as `slack_workspace_id` with an `slws_` value in one place and as `workspace_id` with a `T` value in the other. A channel or parent channel appears as `slack_channel_id` with an `slch_` value, against `channel_id` in Slack's form.

The resource also supports import through the `terraform import` command. The example leaves the identifier as the placeholder `<id>` and uses `example_beta_claude_tag_slack_channel` as the resource name:

```shell
terraform import anthropic_beta_claude_tag_slack_channel.example_beta_claude_tag_slack_channel '<id>'
```